**May the executor and the advisor be the same model?**

Almost always, yes. In the Claude API's beta advisor tool, putting the same ID in the request's `model` (the executor) and in the tool's `model` (the advisor) is a valid pairing for every supported executor but one. For instance, `claude-sonnet-4-6`, `claude-opus-4-8` and `claude-fable-5-2` can each consult themselves. Code that defaults the advisor to the executor's ID breaks on the exception, a model that can run requests yet appears on no executor's advisor list, its own included: `claude-haiku-4-5`.